Brex customers achieve a 94% expense compliance rate, according to Anthropic's case study on the company, while the industry standard hovers around 70%. Brex is a spend management platform that uses Claude in Amazon Bedrock. The study credits the higher rate to AI-driven anomaly detection, which reviews 100% of transactions and identifies out-of-policy spend at the line-item level.